Priyanka, a revenue analyst at a packaging supplier, has a long list of companies and a single thing she wants to know about each: does it ship physical products? Checking one website after another would take her week.

In the Enginy plugin for Claude, the `ai-research-builder` skill is meant for that shape of problem. Enginy's marketplace listing describes it as researching every company on a list with one question. It does so by creating and testing AI Research fields or AI variables, the two Enginy features it builds the question into.

The listing gives three uses for them: classifying accounts, scoring prospect fit, and saving facts for personalization. Priyanka's question is a classification, sorting her accounts into shippers and non-shippers. A question about how well each company matches her ideal customer would fall under fit scoring.